A science museum volunteer, Gustavo, has used Claude to get a three-panel animation of a planet's orbit. Visitors often ask him about comets, and he wants to know whether the same rules apply. Starting over with a fresh drawing would leave him with two layouts that are hard to compare.

Claude can redraw an inline visual, the graphic it builds within a chat answer, with one thing changed. The user names the change, and Claude keeps the same panels with the different input, which shows what holds and what shifts.

Gustavo can continue the same conversation with: "Would this same speed-distance trade-off work for a comet with a really eccentric orbit? Rebuild the same visual with that orbit instead and show me what changes." He gets the same three panels, now running the comet's orbit.